**Reusing existing customer IDs with Claude**

Many platforms already have their own IDs for customers and may want to send those on Claude requests. That isn't currently supported as a replacement. An existing customer ID can be attached to a profile as a reference, but each request has to carry the identifier Anthropic hands back at creation time. Save that value, the user profile ID, and include it whenever a request is made for the customer.